**The optional directories of a Claude skill**

`scripts/`, `references/` and `assets/` are the three optional directories in a Claude skill, the folder built around a required `SKILL.md` instruction file. Anthropic's "Complete Guide to Building Skills for Claude" assigns each one a role:

- `scripts/` holds executable code (Python, Bash, etc.).
- `references/` holds documentation that is loaded as needed.
- `assets/` holds templates, fonts and icons used in output.